**Q: How much is Claude Ultra?**

The Claude Ultra plan costs $200 per month when you subscribe on the web. That figure applies to web subscriptions only. If you sign up through a mobile app, the price may vary depending on your app platform, so the amount shown there can differ from $200. Anthropic can also change the price and the plans at its discretion, which means $200 per month is the current web rate and not a permanent guarantee. Ultra is a paid plan for individual consumers and is currently billed as a monthly subscription only.